A market research bot lets Claude search the web for competitor news. On broad questions, the reply sometimes arrives after a run of searches with no finished report, and the developer has been asking the whole question again from scratch.

What he is seeing is a paused turn. Server tools such as web search run in a server-side sampling loop on the Claude Messages API. When that loop reaches its iteration limit, 10 by default for each request, the response can have `stop_reason` set to `pause_turn`. To continue, add the paused response to the messages unchanged and resend with the same `tools` and no new user message. In Python, where `messages` is the list sent earlier:

```python
if response.stop_reason == "pause_turn":
    messages.append({"role": "assistant", "content": response.content})
    response = client.messages.create(
        model="claude-opus-5-6",
        max_tokens=4096,
        messages=messages,
        tools=[{"type": "web_search_20250305", "name": "web_search"}],
    )
```

Requests that enable Resumable Messages (beta) continue with a resumption token instead.